A prompt frame in Inference hooks is what a Claude Enterprise organization's AI security server receives when it checks a prompt before inference. For an attachment, the frame can hold metadata and extracted text, but never raw file bytes or raw image bytes. Prompt checks therefore don't inspect image-only content, such as a screenshot of a document. The transcript might also contain only the parts of a document that Claude reads as text.